A museum archivist has thousands of pages of exhibition notes and wants to see which people, places and organizations are connected, without reading every page herself. She needs a worked example of turning loose prose into a network of named things and links.

Anthropic's claude-cookbooks repository has a guide for this in `capabilities/knowledge_graph`. It teaches how to build knowledge graphs from unstructured text using Claude, and it covers four classical construction tasks: named entity recognition, relation extraction, entity resolution and entity summarization.

The folder has three parts. `guide.ipynb` is the main tutorial notebook, so she starts there. The `data/` folder holds gold-standard triples, the reference answers used for evaluation. The `evaluation/` folder holds scripts that score precision and recall, and its `evaluation/README.md` explains how to run them.